Marisol runs the website of a small language school, and the teachers have asked her to strip distractions out of the embedded class meeting: no text chat, no polls, but captions and small-group rooms should stay.

Her site uses the Zoom Meeting SDK Web Client View, the full-page Zoom interface driven by the `ZoomMtg` object. The Zoom plugin's `zoom-meeting-sdk-web-client-view` skill, in Anthropic's knowledge-work-plugins repository, lists seven boolean toggles of `ZoomMtg.init()` that default to `true`: `isSupportAV` (audio/video), `isSupportChat` (in-meeting chat), `isSupportQA` (webinar Q&A), `isSupportCC` (closed captions), `isSupportPolling` (polling), `isSupportBreakout` (breakout rooms) and `isSupportNonverbal` (nonverbal feedback).

Because all seven start enabled, Marisol only sets the two that she wants off:

```javascript
ZoomMtg.init({
  leaveUrl: '/meeting-ended',
  isSupportChat: false,
  isSupportPolling: false
});
```

Captions and breakout rooms need no entry.